`message.usage.service_tier` is where the Anthropic Python SDK exposes the service tier assigned to a Messages API request on the Claude API. The tiers that the request may use are set on the way in, through the `service_tier` argument of `client.messages.create`. Below, `"auto"` lets a Claude Opus 4.8 request use Priority Tier when available and fall back to standard. Priority Tier is legacy and requires an existing commitment, which can no longer be purchased.

```python
import anthropic

client = anthropic.Anthropic()

message = client.messages.create(
    model="claude-opus-4-8",
    max_tokens=1024,
    messages=[{"role": "user", "content": "Hello, Claude!"}],
    service_tier="auto",
)
print(message.usage.service_tier)
```